While drafting failure copy for a beekeeping-records assistant, a developer wonders what a customer has already been told when a duplicate signup bounces back to her app. She wants her screen to match.

For linked billing in Claude Platform OAuth (beta), one case has a known answer. Suppose the person's Claude organization is already connected through another of the app's user profiles, so `error_description` starts `This organization already has an active connection`. By the time the redirect URI receives `error=user_profile_already_linked` with the app's `state` value, `auth.claude.com` has asked the person to contact the developer with that error code.

Her screen can therefore repeat `user_profile_already_linked` and show a way to reach support. The support inbox should expect messages quoting the code, and the follow-up starts at platform.claude.com/customers/user-profiles with a search for another of that customer's profiles marked **Linked**.